Developers looking for working code for MCP Apps, the Model Context Protocol (MCP) extension for server-delivered interfaces, were given two places to look in SEP-1865 (created 2025-11-21, now a Final historical record). For client and server SDKs that support the proposed patterns, the reference is the MCP-UI project. For a prototype implementation, written by Olivier Chafik, one of the proposal's authors, the reference is the modelcontextprotocol/ext-apps repository on GitHub.